**Q: I assumed Claude Code skills were only for running procedures. Can one just hold our team's style guide?**

Yes. That kind of skill holds reference content, meaning knowledge that Claude applies to whatever you're currently working on. Coding conventions, design patterns, style guides and domain knowledge all fit here. Step-by-step procedures are the other type, called task content.

Reference content runs inline, so Claude can use it together with the context of your conversation. To build one, write the style guide as Markdown in the body of the skill's `SKILL.md` file and add a `description` to the YAML frontmatter so Claude knows when the skill applies. Keep the guide concise, because a loaded skill stays in context across turns.